**Restoring blocked API calls without rebuilding routines**

Kenji owns his company's Claude organization on the Enterprise plan. Since Claude Sonnet 5 was turned off, members report that Claude Tag routines, the scheduled tasks in their Slack channels, stop at API calls with a permission check message. One member proposes recreating every routine on another model.

That isn't needed. The permission checker that reviews actions in auto mode runs on Claude Sonnet 5, so an Owner or Admin turns that model back on under **Model access** on the **Models** page, `claude.ai/admin-settings/models`. If members use personal connectors in channels, Claude Opus 5 should be turned on there too.

Sessions and routines keep running on the models chosen for them, and auto mode allow rules already added can stay. A routine picks up the change on its next run, so Kenji watches a previously blocked routine and confirms that its API calls complete.